Protecting the default branch against direct pushes has a side effect for teams that apply Claude API resource files from GitHub Actions: the job's `claude-lock.json` commit never lands. The following `ant apply` run of the `ant` CLI works from an outdated lockfile, so it re-creates the new resources or, when the earlier run had updated one, refuses. Letting the workflow push as a GitHub App fixes it. The app goes on the ruleset's bypass list, and its installation token becomes the `token` of `actions/checkout`.